**Four ways to update a Claude Tag Bundle, compared**

In the beta Organization API, a Claude Tag Bundle is an object that carries instructions and grants such as Plugins, GitHub repository access and credentials. Four `POST` endpoints change these parts. The paths in the table follow `/v1/organizations/claude_tag/bundles/{bundle_id}`.

| Endpoint | Path suffix | What it changes | Omitting | Clearing |
|---|---|---|---|---|
| Update Bundle | none | Name, description, instructions | Field unchanged | Null or an empty string, for `description` or `instructions` |
| Update Bundle Plugins | `/plugins` | The whole list, through `plugin_ids` | Nothing changes | Null or an empty list |
| Update Bundle Repositories | `/repositories` | The write-access list, the read-only list | List unchanged | Null or an empty list |
| Update Bundle Credential | `/credentials/{credential_id}` | One credential, which keeps its identifier | Field unchanged | (not applicable to this comparison) |

The two list endpoints place a condition on new entries. A Plugin that an update adds must be available to the organization, whereas a Plugin already in the Bundle can always be kept. A repository entry that the list does not hold must likewise be available to the organization, and a repository changes lists only in a request that sends both.

The first three endpoints share two rules. The later of two updates wins, and a Bundle that is managed in claude.ai answers an update with 400.

Update Bundle Credential has rules of its own. One refused field means that no field is stored. The request must include the secret when it lets the credential match requests that it did not match before, or when it changes a setting in `auth`. A credential with `read_only` set to true is changed in claude.ai.